**Timeline: how AirOps moved from content workflows toward publishing agents**

AirOps helps marketing teams see how their brands show up in AI search and produce content to gain visibility. Anthropic's customer case study traces the company's use of Claude through these stages.

1. **API-based workflows.** AirOps began with Claude's API for content workflows.

2. **Adopting the Claude Agent SDK.** The company then took up the SDK, a collection of tools for building agents on top of Claude Code, and went from initial prototype to production in weeks. CEO Alex Halliday compared it with earlier orchestration frameworks: "Development with the SDK was straightforward and more powerful. Time to quality went from 60 hours to 5 hours."

3. **Alpha.** At the time of the case study, AirOps' agent runtime, built on Claude and the Agent SDK, was in alpha. Ramp, Carta, Klaviyo, LegalZoom, Xero, Vanta, and AssemblyAI were among the customers in the alpha.

4. **Planned general availability.** AirOps planned to make the agent runtime generally available in May 2026.

5. **The longer-term goal.** Halliday described where the work was heading: "We're building toward a world where an agent identifies an underperforming page, drafts updated content grounded in brand voice, and publishes it, with a human only needing to confirm strategy and provide edits when needed." In his account, the agent would carry the task from detection through publication, and the person's part would narrow to strategy and occasional edits. He added that Claude is central to that vision.